**Design note: strict schemas, tolerant implementations**

A tool offered through the Claude API has two halves. The definition is what Claude reads, and the implementation is the application code that runs when Claude requests the tool. This note covers both for a Python application calling Claude Sonnet 5.5 (`claude-sonnet-5-5`).

**The definition.** Every tool is an object holding `name`, `description` and `input_schema`. Inside the schema, `"type"` is `"object"`, `properties` maps argument names to their types and descriptions, and `required` lists the mandatory ones.

```python
weather_tool = {
    "name": "weather",
    "description": "Get current weather information for a location.",
    "input_schema": {
        "type": "object",
        "properties": {
            "location": {
                "type": "string",
                "description": "The location to get weather for.",
            }
        },
        "required": ["location"],
    },
}
```

Adding a second tool takes no extra request. A `news` definition with a required string `topic` joins `weather` in one list, and that list goes to `client.messages.create` as `tools=tools`.

**The implementation.** The schema says that `location` is a string and leaves its wording open. Claude Sonnet 5.5 may send "Paris, FR" for a table keyed on "Paris", so the function should absorb such variation. The mock tools in the Claude Cookbook's extended thinking example show two techniques. The `weather` function keeps only the text before the first comma, using `location.split(",")[0].strip()`. The `news` function matches loosely against its `news_data` dictionary of category headlines:

```python
topic = topic.lower()
for key, headlines in news_data.items():
    if key in topic or (key == "technology" and "tech" in topic):
        return {"headlines": headlines}
return {"headlines": ["No news available for this topic"]}
```

With this matching, "technology news" and "London tech" both resolve to the `technology` category. The last line covers the case of no match by still producing a value, and `weather` does the same with `{"error": f"No weather data available for {location}"}`. Either way, Claude gets a tool result to work from.